A technical lead named Tomasz looks after a repository with several kinds of files in it: app code, build scripts, configuration and documentation. Before he recommends a language add-on for Claude Code to his team, he wants to know exactly which of those files it covers.

The plugin he is weighing is swift-lsp, from Anthropic's `anthropics/claude-plugins-official` repository. It supplies SourceKit-LSP, the Swift language server, to Claude Code so that Swift projects get code intelligence. Its README has a "Supported Extensions" heading with a single entry:

`.swift`

So the files that swift-lsp supports are those whose names end in `.swift`, and no other extension is listed. Tomasz tells the team that the plugin applies to their Swift source files, and that the scripts and configuration files with other extensions fall outside its stated list.